On election night, a local news site's Ruby summarizer logs every server-side failure from Claude under one label, and the editors want gateway timeouts and overloads counted apart. The Claude API SDKs give those two statuses their own classes. In Ruby, a 504 raises `GatewayTimeoutError` and a 529 raises `OverloadedError`. Java and PHP call them `GatewayTimeoutException` and `OverloadedException`.

The broad class, `InternalServerError` in Ruby or `InternalServerException` in Java and PHP, catches every 5xx, including 500, 504, and 529. It has to be placed last:

```ruby
begin
  # call Claude
rescue Anthropic::Errors::GatewayTimeoutError
  # 504
rescue Anthropic::Errors::OverloadedError
  # 529
rescue Anthropic::Errors::InternalServerError
  # any other 5xx
end
```

These classes go by HTTP status. A 503 whose type is `overloaded_error` counts as a 5xx, so it lands in the final branch.